**Q: If I leave Claude Code running scheduled tasks in a terminal while I'm away, does it keep spending usage on suggesting my next prompt every turn?**

It slows down after a while. Claude Code 2.1.325 (November 13, 2026) changed prompt suggestions in the terminal so that they refresh less often once 8 turns in a row have been started by background or scheduled tasks. The aim was to save usage. The reduced rate lasts until you press a key or return to the terminal. Suggestions are refreshed less frequently during that stretch rather than switched off, and the trigger is 8 consecutive turns of that kind.